Copy, create folder, delete, download file, list, move, preview file, search and upload file are the operations named in a family of Claude plugin tools that share the prefix `prophecy_databox`:

```
prophecy_databox
prophecy_databox_copy
prophecy_databox_create_folder
prophecy_databox_delete
prophecy_databox_download_file
prophecy_databox_list
prophecy_databox_move
prophecy_databox_preview_file
prophecy_databox_search
prophecy_databox_upload_file
```

This group of databox tools belongs to Prophecy DataGPT, which Prophecy offers for governed data work in Claude.